**Troubleshooting after an update to Claude Code 2.1.354**

Each symptom below matches a change in Claude Code 2.1.354, followed by its fix.

*The `sonnet` model returns an error.* This is marked as a breaking change. Sonnet 5.6 gives an error if the environment variable `CLAUDE_CODE_EXTRA_BODY` sets thinking to `disabled` or `between_tools`. Drop that setting, or pin Sonnet 5.5, which accepts `between_tools`.

*A session no longer starts.* When the settings `forceLoginOrgUUID` and `forceRemoteSettingsRefresh` are used together, some sessions with a login from another organization don't start. Sign out and then sign in:

```bash
claude auth logout
claude auth login
```

*A plugin installed from npm stops working.* Such plugins need npm 7 or later. Where a wrapper stands around `npm`, it has to pass on `NODE_OPTIONS` and stay in the same folder.

*An @-mentioned file isn't attached.* @-mentions leave out some symlinks that lead outside the project. Add a `Read` allow rule for the file that the symlink leads to.

*Windows doesn't load a linked project file.* Project agents, commands and `.mcp.json` files that link to a network share load once the folder is trusted.

*Self-hosted runner sessions fail, hang or switch model.* The runner's default Opus and Sonnet changed, and these outcomes can follow when access or quota is missing. Set both `ANTHROPIC_DEFAULT_OPUS_MODEL` and `ANTHROPIC_DEFAULT_SONNET_MODEL`. If a session is sent `claude-opus-5-6` by name, those variables don't cover it: add the model to a gateway that lacks it, or set `"fallbackModel": ["claude-opus-5-5"]` in the runner's settings.